**When `tokens.css` can be left out**

`tokens.css`, the stylesheet form of a design system's values, is optional in one case in Claude Desktop on third-party (3P): when a folder is added in Settings on version 6.6395.0 or later. Claude Desktop then generates the file from `tokens.json`, which holds the brand's colors, text styles, spacing, and corner radius. It also replaces an existing `tokens.css` if that file's first comment says it was generated from `tokens.json`. The exception doesn't extend to plugins, which must always include `tokens.css`.